Hana, a data journalist, expects a written analysis and a chart from Claude but gets text that ends mid-table and no graph.

The sample run of the Claude Cookbook recipe "Using Haiku as a sub-agent" (March 13, 2024) showed the same symptom. It asked Claude Opus 5.5 to analyze Apple's fiscal 2023 net sales and to put matplotlib code inside `<code>` tags, using this Python SDK call:

```python
response = client.messages.create(model="claude-opus-5-5", max_tokens=4096, messages=messages)
```

The response stopped partway through a table of product categories, in the iPad row, before any `<code>` block appeared. The extraction step, which needs both `<code>` and `</code>` to return code, therefore printed "No matplotlib code found in the response." and no graph was produced.

Hana can check her own run by reading the printed response. If it ends before both tags appear, the extraction step has nothing to execute.